**Q: The sandboxes in the claude-quickstarts OpenShell demo are capped on CPU and RAM out of the box, aren't they?**

They are not. The demo, which runs each Claude Managed Agents session in an NVIDIA OpenShell sandbox, sets no CPU, memory or disk limit. You can add the first two through `SANDBOX_CREATE_ARGS`, a variable whose contents the host script `on-work.sh` adds as extra flags to `openshell sandbox create`. The `--cpu` flag adds a CPU limit and `--memory` adds a memory limit.

Check your Docker setup before relying on them. Rootless Docker without cgroup delegation accepts both flags and enforces neither, so a sandbox created there with `--cpu` and `--memory` still has no working limit on either resource.